# Side by side: one API guide packaged two ways

The same three sentences can be sent to `claude-opus-5-6` through the Claude Messages API in two layouts. Both use a `search_result` block, the content type that lets Claude cite a developer's own documents, and both share one `source`, one `title` and `"citations": {"enabled": true}`. Only the `content` array differs.

**Layout A** joins everything:

```json
[
  { "type": "text", "text": "Authentication: All API requests require an API key. Rate Limits: The API allows 1000 requests per hour per key. Error Handling: The API returns standard HTTP status codes." }
]
```

**Layout B** gives each topic its own text object:

```json
[
  { "type": "text", "text": "Authentication: All API requests require an API key." },
  { "type": "text", "text": "Rate Limits: The API allows 1000 requests per hour per key." },
  { "type": "text", "text": "Error Handling: The API returns standard HTTP status codes." }
]
```

A user asks how many requests a key may make per hour. The result, the only one in the request, has the source `https://docs.company.com/api-guide` and the title "API Documentation". A `search_result_location` citation supporting the answer differs as follows:

| Field | Layout A | Layout B, citing the rate-limits block |
| --- | --- | --- |
| `search_result_index` | 0 | 0 |
| `start_block_index` | 0 | 1 |
| `end_block_index` | 1 | 2 |
| `cited_text` | All three sentences | "Rate Limits: The API allows 1000 requests per hour per key." |

Layout A leaves only one unit to cite, so questions about keys, limits or status codes all return the identical full text. Layout B offers boundaries between topics, and the citation can isolate the sentence that matters. In both columns the start index is inclusive, the end index is exclusive, and `cited_text` reproduces the blocks in that range exactly.